The workspace for ZDR traffic is where a platform on Claude Platform sends the requests of a customer who is going from Enterprise Frontier Safeguards (EFS) to zero data retention (ZDR), unless the rules for stopping ZDR apply. The requests continue to carry the customer's user profile ID. During this change the platform doesn't touch the eligibility mark on the user profile, since a single mark covers EFS and ZDR alike. Moving the traffic is the only action taken.